A veterinary clinic's only developer wants an assistant that summarizes each day's appointment notes. Her task list has grown far past the assistant itself: a loop that feeds tool results back to the model, a safe machine for running commands, and servers to keep it all alive.

Claude Managed Agents takes those items off the list, because it is a hosted agent. Anthropic runs the agent loop, the sandbox and the infrastructure, and the developer just defines the agent. She supplies an agent config (tools, skills, model and system prompt) and an environment config (the sandbox), and each run is a session. Anthropic provisions a sandboxed container per session for the tools. The exception is a `self_hosted` environment, where tools execute on the developer's own worker.